Setting up a trial port of a media encoder, Svetlana considers giving the second translating agent a normal checkout of the repository and telling it to ignore the porting rules. It seems simpler than copying files around.

Anthropic's Claude Code Migration Kit rules this out in its stress-test prompt, `prompts/03-stress-test.md`. In the bakeoff, Translator B is the baseline that the rule-following Translator A is compared against. It gets a scratch directory outside the repo containing only the chosen original files, copied out. Because it is not a checkout, the rulebook and inventory are not on disk to find.

Translator B receives one instruction: port these files the way a fluent `[target language]` engineer would write them natively. Svetlana's plan fails twice, since B must never see the rulebook or even learn it exists: "one glimpse and it stops being a baseline."